Kwame, a QA engineer, runs a long series of commands against one Model Context Protocol (MCP) server while exploring a bug in an inventory tool. He would like to connect at the start of the session and then keep sending commands over that same connection.

He already has a tool for this if he uses the MCP Inspector. The `@modelcontextprotocol/inspector` package also installs `mcpdo`, a connection client that connects to a server once and keeps the connection open across many commands. It is built on the same core as the Inspector's Web, CLI and TUI clients, and it comes in the same package, so Kwame has no second package to look for.

One condition matters before he leans on it: `mcpdo` is experimental. For scripted work in CI and shell pipelines, the Inspector also provides its CLI client, started with `npx @modelcontextprotocol/inspector --cli`.